**No partial tag updates on a project**

Several tag changes bundled into a single request never land halfway on the Claude project the request names: the outcome is the full set of changes or no change. That makes it possible to send related edits together, such as replacing one tag's value while removing another tag with `null`. This guarantee comes from Update Project Tags, which belongs to the Admin API for project tags that eligible Claude Enterprise organizations can use in beta.